**I typed a prompt right after launching Claude Code in my terminal and it sat there for a moment before sending. Same thing after `/clear`. Is it stuck?**

If you have `SessionStart` hooks, it may be waiting for them. After you start a terminal session or run `/clear` in one, Claude Code holds your prompt until the synchronous `SessionStart` hooks have finished, so that Claude has the context they provide. To edit the prompt during the wait, press `Esc`, and it returns to the input.

The wait doesn't guarantee context from every plugin, though. When a plugin finishes loading after the session has started, your prompt can reach Claude without the context from that plugin's hooks.